An undergraduate on a summer project copied a setup script from another student and ran it on his own tissue samples. It stops immediately, saying it cannot find the column that tells it which run each cell came from.

In scvi-tools, a "batch_key or labels_key not found" problem means the name passed as `batch_key` or `labels_key` does not match a column in `adata.obs`, the per-cell table of the AnnData object. The scvi-tools troubleshooting guide in Anthropic's bio-research plugin gives column name mismatch as the cause. Its fix lists the available columns and then searches, ignoring case, for names containing "batch" or "sample":

```python
print(adata.obs.columns.tolist())

for col in adata.obs.columns:
    if 'batch' in col.lower() or 'sample' in col.lower():
        print(f"Potential batch column: {col}")
```

He then passes the name his own dataset actually uses.